Two tools at a wedding-venue business got the same cost-saving tweak, and only one became cheaper. The booking chat sends the same venue brochure with every question. The other tool reads each vendor quote once and never sees it again.

The tweak was prompt caching on the Claude API, switched on in the Python SDK like this:

```python
response = client.messages.create(
    model="claude-opus-5-6",
    max_tokens=16000,
    cache_control={"type": "ephemeral"},
    system=brochure_text,
    messages=[{"role": "user", "content": "Summarize the key points"}]
)
```

Caching pays off only on repeated context. The first request gets no discount, so a quote that is read once saves nothing. The brochure repeats, and later requests pay less for it. Even then only the cached portion is cheaper, not the new text or the reply. The price of a cache read differs by model, so savings should be estimated for the model in use.